**Q: I'm new to cold outreach and don't want to hand-write hundreds of emails. Can the Enginy plugin for Claude write a different one for each person?**

That is the job of the `ai-message-builder` skill in the Enginy plugin. According to the plugin's Claude marketplace listing, it writes a personalized email for each prospect, drawing on that person's company and role. It relies on a feature called AI Messages, which generates full emails at send time. The skill's description names two further steps. One is to preview an example with missing data, which shows how an email reads when some prospect details are absent. The other is to include an unsubscribe option, in line with the listing's instruction to put one in every cold email.